The document index in a Claude API citation tells you which of your supplied documents Claude is citing. It is 0-indexed and follows the list of all documents in the original request. In a request with three documents, the first has index 0, the second has index 1 and the third has index 2.